**`HKCU` policy and `remoteFileDownloads` on Windows**

A per-user policy (`HKCU`) on Windows can override the Enterprise Admin Console's value for `remoteFileDownloads`, the key that governs downloads from SSH hosts and WSL Code sessions in Claude Desktop 5.1231.0 or later. The console's value yields to a policy of only app-behavior keys that holds this key. On a Windows device with no machine policy (`HKLM`), a per-user policy counts as that kind of policy. As a result, whoever can write to `HKCU` can set `all` over the console's `none`.